**I assumed pursuit-plan in the Humantic AI plugin for Claude was for ranking a whole batch of accounts I'm already talking to. Is it?**

It isn't. The `pursuit-plan` skill deals with one named target account, and it designs the pursuit of that account before the first touch. The Humantic AI plugin's listing says the plan covers why now, who has to move, the way in, the first three touches, and when to walk away. A ranked list comes from a different skill in the same plugin, `prospecting`, which builds a short, ranked list of accounts and people to work this week.